The Diversion plugin for Claude Code has session recording switched off by default. A user who wants it on takes three steps. The first is to run this command:

```
/plugin configure diversion@diversion
```

The second step is to turn on the "Record sessions" setting, and the third is to restart Claude Code.